**The Slack page in Claude Tag admin settings**

The Slack page, at https://claude.ai/admin-settings/claude-tag/channels/slack, is where an organization owner makes most changes to the organization's Slack defaults. Those defaults form the broadest of the standard levels that Claude Tag settings are inherited from, above workspaces and channels. They are edited in claude.ai only. The Claude Tag API, a beta for Claude Enterprise organizations, can't change them, although it can update a channel's or a workspace's settings.